**When Anthropic releases a new model, how long until government users can get it, and who decides who uses it?**

It depends on how the agency accesses Claude. The Claude for Government application, Anthropic's FedRAMP High product, typically receives new Claude models shortly after their commercial release, according to Anthropic. Within it, administrators choose which models each user can access, so a model's arrival doesn't automatically put it in every user's hands. Claude in Amazon Bedrock in AWS GovCloud works differently: AWS authorizes each model separately. Current lists are kept in two places, "Model availability in Claude for Government" for the application and "AWS services in scope for FedRAMP" for Bedrock in GovCloud.